**What a session `budget` measures**

A session `budget` in Claude Managed Agents (beta header `managed-agents-2026-04-01`) is a hard cap, and the quantity it is checked against is the session's list-priced spend. `USD` is the only currency. The `amount` is an integer written as a string, in cents: `"500"` means $5 and `"2500"` means $25.00.

```json
"budget": {
  "type": "limit",
  "max_list_cost": { "amount": "500", "currency": "USD" }
}
```

The field is optional and can be added only at session creation.